The bucket name chosen for a homework-planner app turns out to be taken, and the developer wonders whether to keep retrying or just type a new name into the deploy command.

Neither is the fix when setting up customer-owned storage on Amazon S3 for Enterprise Frontier Safeguards (EFS, in beta). Replace the storage destination, the Claude Console's entry for your bucket:

- **CloudFormation:** delete the failed stack and the storage destination, then connect a new storage destination with another bucket name.
- **Terraform:** when another AWS account holds the name, Terraform creates nothing, and applying again doesn't help. Delete the storage destination, connect a new one with another bucket name, and apply with the commands that the **Connect storage** dialog gives for it.

With Terraform, a bucket that your own account has from an earlier apply is a different case: keep that name.